The host api.devexpress.com is where one component of the Dx Reporting plugin for Claude connects. Most of what the plugin contains is skills for DevExpress XtraReports, plus an agent for report layouts, but the marketplace listing also shows one connector with that DevExpress address as its destination. That connector is named Dxdocs.